**Two destinations for an identity provider JWT**

A back end that bills customers through Linked billing (beta) presents a JWT from its identity provider in two places, and each checks the audience. Federation, used for Claude API access, looks for the audience in your federation rule; a rule with a blank audience expects `https://api.anthropic.com`. The other destination is `auth.claude.com`, which receives the JWT as the client assertion. It requires a single audience: the app's **Expected audience**, found on the **Client authentication** tab.